**Building a custom IAM policy for EFS setup in four layers**

To configure Enterprise Frontier Safeguards (EFS, beta) on Claude Platform on AWS, the IAM principal you sign in with needs permission to set up storage. `AnthropicFullAccess` includes that permission. If you write your own policy, assemble it as follows.

**Layer 1: storage destinations.** Allow these `aws-external-anthropic` actions on `Resource: "*"`:

```
RegisterAccountExternalStorage     connect a destination
ActivateAccountExternalStorage     run Test setup
GetAccountExternalStorage          view a destination
ListAccountExternalStorages        list your destinations
UpdateAccountExternalStorage       change the display name
DeregisterAccountExternalStorage   delete a destination (S3 bucket stays)
```

**Layer 2: organization settings.** These use the same prefix and the same resource:

```
GetAccountPrograms             see what Anthropic approved for you
GetAccountWorkspacePolicy      see the policy for new workspaces
UpdateAccountWorkspacePolicy   change that policy
UpdateComplianceSettings       change the Compliance API setting
```

Layers 1 and 2 total ten actions. Include them even when the "IAM actions for Claude Platform on AWS" page omits them.

**Layer 3: console, workspaces and keys.** That same page lists eight more actions, needed for adding cloud resources (part 1 of setup) and turning EFS on for a workspace (part 2): `AssumeConsole`, `CreateWorkspace`, `ListWorkspaces`, `GetWorkspace`, `UpdateWorkspace`, `RegisterKey`, `ListKeys` and `GetKey`.

**Layer 4: AWS STS.** Grant `sts:GetWebIdentityToken` and `sts:TagGetWebIdentityToken`. They carry the `sts:` prefix, so a policy limited to `aws-external-anthropic` lacks them. `AnthropicFullAccess` already contains both.

The four layers come to twenty actions. One addition is conditional: attaching a customer-managed key, which is optional and permanent, also requires the KMS permissions for that key.